**What to do when a group keeps nearing its limit**

A team that repeatedly runs close to its spend limit may need a lower effort cap, clearer guidance on model choice, or a bigger limit, and an automatic increase skips finding out which. Asking the team through a short survey or running a smart report scoped to it answers the question. Work that proves high in value warrants a raise, as the people hitting limits are often the top adopters. On Claude Enterprise, admins spot the pattern through Time at limit on the Usage page, checking weekly in the initial rollout and monthly after that.